**`/law-student:bar-prep-questions` and the bar date**

`/law-student:bar-prep-questions` is a skill in the law-student plugin of Anthropic's claude-for-legal repository. It schedules MBE (Multistate Bar Examination) question sets and essay practice backward from the student's exam date, and it filters that work to the essay subjects of the student's jurisdiction. The two inputs it relies on, bar jurisdiction and target date, are captured in Part 1 of the setup skill `/law-student:cold-start-interview`, which asks for them if the student knows them.